**Gathering background before an important call**

Before a major call, the relevant background is spread across calendar entries, Slack, email and the notes from previous meetings. A user who wants that context collected can delegate the job to Claude instead of visiting each place personally. The product for this is Claude Cowork, which can draw on all four of those sources to help the user get ready for the call.